**Five plausible beliefs about Managed Agents multiagent sessions, corrected**

Claude Managed Agents (beta) lets a coordinator agent on a session's primary thread delegate to subagents, each in its own thread. Under the `auto` tool permission, the server evaluates tool calls and may allow one, deny it, or reach no determination and pause it for approval.

*"My task description counts as intent only when it is a chat message."* The server recognizes two sources of client intent under `auto`, both on the primary thread: the text of `user.message` events and the description in a `user.define_outcome` event.

*"The coordinator speaks for me when it briefs a subagent."* Its messages to a subagent are not client intent. Nothing else in a subagent's thread is either, since the client posts no messages there. This does not make such text harmless: the server can read other text in the session, and it can sway an `auto` decision, even toward allowing a call.

*"A denied call ends the subagent."* When the server denies a subagent's call under `auto`, an error tool result lands on that subagent's thread stream and the subagent carries on running.

*"An interrupt with no thread named stops just the coordinator."* A `user.interrupt` lacking `session_thread_id` stops the subagent threads along with the primary. When dynamic workflows are on, naming the primary thread does not shield open workflow runs: the effect on those runs and their threads matches that of an interrupt with no `session_thread_id`.

*"A thread waiting on a tool call must be interrupted before archiving."* The `requires_action` state qualifies as idle for archiving, so the parked thread can be archived directly. A thread whose workflow run is still open is the exception and cannot be archived.